**Minimal C# for creating a managed agent?**

Need the model, system prompt and tools set. Claude Managed Agents, Anthropic C# SDK.

**Answer:** Use `client.Beta.Agents.Create`, which belongs to the Managed Agents beta and adds its header itself. The model is passed as a `BetaManagedAgentsModelConfigParams` object holding the ID, here `claude-opus-5-6`:

```csharp
using Anthropic.Models.Beta.Agents;

var toolset = new BetaManagedAgentsAgentToolset20260401Params
{
    DefaultConfig = new() { PermissionPolicy = new BetaManagedAgentsAutoPolicy() },
};
var agent = await client.Beta.Agents.Create(new()
{
    Name = "Coding Assistant",
    Model = new BetaManagedAgentsModelConfigParams { ID = "claude-opus-5-6" },
    System = "You are a helpful coding assistant.",
    Tools = [toolset],
});
```

`System` carries the system prompt and `Tools` takes a list, in this case the agent toolset. The agent is persistent, so create it once during setup and store `agent.ID` for your sessions.